To keep things fresh, a brewery's fermentation monitor pastes the newest tank temperature into the `system` prompt before each call to `claude-haiku-5-5`. That triggered Claude API 400 errors about thinking blocks, so the developer hardcoded `thinking.block_binding.prefix_mismatch_behavior: "drop_block"` (with the beta header `anthropic-beta: thinking-binding-controls-2026-08-01`) and closed the ticket.

This hides the problem without solving it. `"drop_block"` discards thinking whose preceding content changed. Because the prompt changes on every turn, every turn loses the thinking from earlier turns, and the added cost comes back each time.

The setting has two intended uses. One is keeping existing conversations going while they hold a change that is being fixed. The other is a planned drop, such as after the app writes its own summary. For the monitor, the right move is to leave `system` alone and send each new reading at the end of the conversation.